**Design note: planning for a missing embedded site in our MCP App**

**Context.** Our MCP App runs in Claude from a remote MCP server. We plan to show our product's editor as an embedded site, which is a website loaded in an `<iframe>` inside a view. A view is one rendered instance of the app's UI in Claude. Claude has to allow the editor's origin for the connector, and in several cases the view opens without the editor.

**Case 1: directory connector, origin blocked.** A directory connector has a listing in the Connectors Directory. When Claude blocks an origin there, the view opens and the frame doesn't show the site. Claude gives the user no message.

**Case 2: custom connector, feature unavailable.** A custom connector is added by URL and matches no listing. Only a limited set of organizations have embedded sites for custom connectors, and even they don't have them in every conversation. Without the feature, the origins are blocked whatever the user allows, and Claude usually skips the permission request.

**Case 3: custom connector, feature available.** The site waits for the user to allow its origin. The request can warn that Anthropic hasn't reviewed the connector or the websites. Users can proceed anyway, and our onboarding text should mention the warning. Users of a Verified listing that allows the origins don't get it.

**Limits of our testing.** Trying a custom connector shows whether our own organization has the feature. We can't infer from it what customers in other organizations see.

**Decision.** The view ships with a fallback that appears whenever the editor's origin isn't allowed, and it stays in place even if the editor loads in all of our internal tests.